**The tempting one-line fix to `.env`**

Adding a single missing variable to `.env` looks like a quick way past a Compose error in an upgrade of self-hosted Claude Managed Agents, but it can bring the stack up on an empty database. That happens when `CMA_PG_USER` is the only name supplied, and also when a volume name is wrong. Manual entries are appropriate only where the script's own error requests them. The proper response to `required variable CMA_PG_USER is missing a value` is to rerun that script, `keep-names.sh`, which writes the database and volume names.